**Q: I assumed effort had to stay fixed for a whole conversation or I'd lose prompt caching. Is that so on the newer Claude models?**

There's a way to change it and keep the cache. Claude Fable 5.2, Claude Mythos 5.2 and Claude Opus 5.6 support per-message effort, which lets you change the effort level (how many tokens Claude spends responding) partway through a conversation using a per-message `output_config`. Changing it this way preserves the prompt cache. A conversation on Claude Opus 5.6 could, for example, run at `medium` and switch to `high` when a harder question arrives. Per-message effort works only on supported platforms, so confirm that yours is one before depending on it.